**Sign-off checklist: a Ruby service stops sending `skills-2025-10-02`**

Use this list before merging a change that takes a Ruby integration off the Agent Skills beta. Agent Skills are folders of instructions, scripts and resources that extend Claude, and the Skills API creates and manages them. The API no longer needs a beta header. Migration is optional, because requests that still send the header keep working and keep receiving the beta response shapes.

- [ ] **Header gone.** No request carries `anthropic-beta: skills-2025-10-02`. SDK calls go through `client.skills`, the non-beta namespace that replaces `client.beta.skills`.
- [ ] **SDK release confirmed.** If any call stays on `client.beta.skills`, the Ruby SDK is 1.67.0 or later. Releases before 1.67.0 attach the header from that namespace even when the call passes no beta names.
- [ ] **Fields renamed.** The code uses `display_name` and `latest_version_id`, and it reads `source.type`.
- [ ] **Stored versions converted.** Each saved epoch-microsecond string, such as `"1759178010641129"`, has become the version's `id` or `latest`.
- [ ] **Deletes reviewed.** Someone has read every delete call knowing that removing a Skill now removes all of its versions as well.

The first two boxes cover the header step, and the other three cover the remaining steps of the four-step migration. For the version box, inspect the `container` value of each Messages request:

```json
{
  "skills": [
    {
      "type": "custom",
      "skill_id": "skill_01AbCdEfGhIjKlMnOpQrStUv",
      "version": "skver_01AbCdEfGhIjKlMnOpQrStUv"
    }
  ]
}
```

Three kinds of value are accepted in `version`: a version ID like the one above, the word `latest`, or the catalog version when the reference points to an Anthropic Skill.